Hassan writes grant applications for a community garden. After asking an AI assistant for statistics, he pastes each number into a search box and hunts for where it might have come from, which eats most of an afternoon.

A tool with citations enabled suits him better, and Research mode in Claude is one example. With citations turned on, the specific facts in an answer come with sources that he can check. This matters because generative AI writes word by word from what tends to follow what, a mechanism Claude Academy calls Next Token Prediction, and fabrication clusters in precise details such as statistics, dates and URLs. Citations are a mitigation that pushes this limitation further out. Hassan can make his request in Research mode and then compare each figure with the source cited for it.